**A modern host that Claude cannot find**

To keep things simple, Noor deployed her language-tutoring MCP server on a machine with only an IPv6 address and published a single `AAAA` record for it. Her own browser loads the endpoint, but adding it as a connector on claude.ai ends in "Couldn't reach the MCP server."

The cause is the address family. claude.ai connectors are IPv4-only. An `A` record maps a hostname to an IPv4 address, while an `AAAA` record maps it to IPv6, and Claude rejects the connection when the hostname has no `A` record in public DNS. A hostname that publishes nothing but `AAAA` records cannot be reached by a connector at all.

Noor needs an endpoint with a globally routable IPv4 address, such as a cloud host with a public IP, a public reverse proxy, or a tunnel, with an `A` record visible in public DNS.